**Previews, records and coordination events in Claude Managed Agents streams**

A Claude Managed Agents stream (beta header `managed-agents-2026-04-01`) can deliver an agent's text in two forms. The *record* is the buffered `agent.message` event, which carries the complete content. The *preview* consists of `event_delta` fragments sent while the model is still generating, requested with `event_deltas=["agent.message"]`.

One guarantee relates the two: the concatenated deltas form a prefix of the buffered text. The prefix may be shorter than the whole message, because deltas can be shed under load. A client therefore never merges the two forms. When the buffered event arrives, it replaces the preview in a single step, which is what the Python SDK helper `accumulate_managed_agents_event` does.

Shedding should be distinguished from a total absence of deltas. A connection that opens normally and only ever yields buffered events has had its `event_deltas` parameter stripped. No error is raised, and the cause is a beta header that doesn't carry the feature.

In a multiagent session, a coordinator on the primary thread delegates to children on their own threads, and each connection previews only the thread it reads. The primary thread alone carries three events that describe the delegation:

| Event | Meaning | Fields |
|---|---|---|
| `session.thread_created` | A child was spawned | `session_thread_id`, `agent_name` |
| `agent.thread_message_sent` | The coordinator handed off a task | `to_agent_name` |
| `agent.thread_message_received` | A child reported back | `from_agent_name` |

The `session_thread_id` in the first event identifies the child stream to open in order to preview that child's text.